Hints for an escape-room chain's stuck players come from a backend that calls Claude. The backend signs in with Okta tokens, and its developer wonders how Anthropic can tell a token meant for the Claude API from one that was minted with a different recipient in mind.

The answer is the `audience` match in a Workload Identity Federation (WIF) rule. A federation rule describes which identity tokens can be exchanged for an Anthropic access token. On the Okta custom authorization server, set the audience to `https://api.anthropic.com`, so that issued tokens carry it in the `aud` claim; Anthropic validates `aud` against this fixed value. Then repeat the value in the rule:

```json
"match": {
  "subject_prefix": "0oa1b2c3d4e5f6g7h8i9",
  "audience": "https://api.anthropic.com"
}
```

With the audience pinned, Anthropic rejects tokens issued for a different audience. The `subject_prefix` line pins the service app's Client ID alongside it.